**Q: Once I have an element reference like "ref_7" from the browser tools in the Claude Messages API, I can keep using it in any tab for the rest of the session, can't I?**

No, two limits apply. A reference is scoped to the tab that produced it, and it becomes stale after navigation or a major re-render of the page.

References are carried by the `BrowserRefTarget` object, which identifies an element on the page. Its `type` is `"ref"`, and its `ref` string is a value returned by a prior `read_page` or `find` result:

```json
{ "type": "ref", "ref": "ref_7" }
```

If `"ref_7"` came from one tab, it belongs to that tab only, and it goes stale when that tab navigates.